**Q: One of our users is getting a new computer. Can they move their chats and sessions from one Claude Desktop install to another? We're on a third-party deployment.**

They can once export is enabled. Claude Desktop v1.32352.0 (2026-08-17) added `claudeAiImport.exportEnabled` for third-party (3P) deployments, off by default. Two settings must both be `true`:

- `claudeAiImport.enabled`
- `claudeAiImport.exportEnabled`

With both set, the user opens Settings > Import & export and exports that computer's chats, Cowork tasks, and Code sessions as a zip. Another install can import the zip. Setting only one of the two keys is not enough to give users the export.